**`mcp.ToMessage` accepts only `user` and `assistant` in Go v2 (Claude API)**

`mcp.ToMessage` in Anthropic's Go SDK checks the role of its input as of v2, the major version that uses API version `2026-10-21`. The roles `user` and `assistant` are accepted. Any other role makes the function return an error of type `*mcp.UnsupportedValueError`. In v1 it performed no such rejection and copied whichever role it received into the message, so callers upgrading from v1 may see an error for input that used to go through.